Fields in a Claude Sonnet 5.6 response may arrive in a different order than your schema lists them, so code for structured outputs or strict tool use should read by key. It should also run on the newest SDK version and parse only the final `text` block, because incomplete JSON can appear in blocks before it. One check comes ahead of all parsing, and that is the stop reason: tool calls run only when it is `tool_use`, and JSON output is used only when it is `end_turn`.